`MessageAccumulator` and `BetaMessageAccumulator` are a pair of stream accumulators in the Anthropic Java SDK. An accumulator takes the events of a streamed Claude reply and builds the final message from them, including content, tool calls, stop reason and usage. Each one belongs to a particular Messages client: `MessageAccumulator` serves streams from `client.messages()`, while streams from the beta client, `client.beta().messages()`, call for `BetaMessageAccumulator`.